**Typing the usual settings command in the browser**

Owen, a technical writer who maintains a docs repository, is away from his own computer and opens Claude Code in a browser at claude.ai/code. He wants to look at his options and types `/config` out of habit, unsure whether the command does anything there.

It does: in the browser at claude.ai/code, the Claude Code `/config` command opens **Settings > Code**.

If what Owen wants is to change a setting for the cloud session itself, there are two routes. A cloud session runs on a fresh clone of his repository in a cloud environment, and he can set an environment variable on that environment. Where the session reads the repository's shared `.claude/settings.json`, which requires that it started with one repository and none was added since, he can commit the key to that file instead.